**Leftover project data after a `Couldn't delete` report in Claude Code**

When clearing a project's Claude Code data ends with `Couldn't delete`, deal with the listed items before retrying: for each one, resolve whatever caused the failure or do what the printed instructions say. After that, repeat the command that failed, which is `claude purge`, supplying the project's path if you originally chose the project from the interactive list. One exception applies to failures on versions older than v2.1.339, where you must additionally remove by hand any listed paths under `~/.claude/projects/`, `~/.claude/tasks/`, `~/.claude/debug/`, or `~/.claude/file-history/`.